# Comparing four Zoom OAuth error responses

The partner-built Zoom plugin in Anthropic's knowledge-work-plugins GitHub repository includes an OAuth skill, and that skill's token lifecycle guide lists four errors a Zoom integration can meet. They involve three credentials. An authorization code is the temporary code an app exchanges for an access token. An access token authenticates API requests. A refresh token obtains new access tokens without sending the user through authorization again.

| Code | Error text | Meaning | Action |
|---|---|---|---|
| 4733 | Invalid authorization code | The code outlived its 5 minutes or was already used | User must re-authorize |
| 4735 | Invalid refresh token | The refresh token expired or was rotated | User must re-authorize |
| 4741 | Token has been revoked | The token was explicitly revoked | User must re-authorize |
| 401 | Unauthorized | The access token is expired or invalid | Refresh if a refresh token is available, otherwise re-authorize |

The three numbered Zoom errors share one remedy, which is a new authorization by the user, but each points to a different cause. Error 4733 concerns the short-lived, single-use code. Error 4735 concerns the refresh token, which stops working either through age or through rotation, the process in which every refresh issues a new refresh token and invalidates the previous one. Error 4741 reports a deliberate revocation.

A 401 is the only entry where the guide offers a path that may not involve the user. If the app holds a refresh token, it can use it to get a new access token. That condition matters because the guide says S2S OAuth and Chatbot flows have no refresh tokens, while User OAuth and Device Flow do.